In Mode A, its pre-create gate, the `tres-rollup-review` skill of the TRES Finance plugin for Claude Code gives each candidate rollup rule exactly one verdict. PASS means the rule is clean and ready to propose, and it includes the exact sub-transaction and parent-transaction count. DROP means the rule matches 0 sub-transactions and must not be created. FIX means there is a config problem and states the exact change, such as "minAmount > maxAmount" or "recipientIdentifier on an INFLOW rule — should be senderIdentifier". Overlaps are reported as notes, not as DROP or FIX.